# Early stops in a resumable batch request

A Message Batch on the Claude API holds many requests, and each has its own outcome. When a request enables Resumable Messages, a beta feature behind the `resumption-2026-10-08` header, one possible outcome is a pause: the request stops before Claude finishes its turn and hands back a resumption token. The pause belongs to that request alone. The batch does not pause, and the interrupted turn can be picked up in a batch created later.

Not every early stop is a pause of this kind. A request can stop short and carry no token at all, so enabling the feature does not guarantee that there is something to send back. Refusals are the fixed case: a refusal inside a batch comes without a resumption token, and it needs a retry rather than a resume.

Refusals on `/v1/messages` work differently. There, a refusal can return an `available_on_other_model` token, which is used for a retry on another model. Batches reject this kind of token, and its only destination is `/v1/messages`. A refusal therefore has no token route through a batch in either direction: batches neither issue a token for a refusal nor take the one that `/v1/messages` issues.

The server timeout is also less predictable in a batch. The `server_timeout_minutes` field (`serverTimeoutMinutes` in Java and PHP, `ServerTimeoutMinutes` in C# and Go) is unavailable to batch requests, which leaves the default. On reaching the default, a batch request might continue to run instead of stopping. Should it pause, no special handling applies, and it is resumed the way any paused request is.